Diagnosing fractional credits and reporting discrepancies in Google Analytics 4 (GA4), while avoiding causal claims, is the purpose of one skill in the Claude plugin GA4 Skills by Automations.app. It sets event-scoped attribution outcomes against session/first-user acquisition and model changes. That skill is named `ga4-attributed-credit-reconciliation`.